**Which Claude setting scored highest on deep research?**

Quality is my first priority. Of the Claude models Anthropic tested on DeepResearch Bench II, which came out ahead, and what did it cost?

Claude Fable 5.1 at `high` effort finished first, with 62.5% on the 44 research tasks that every setting answered and the judge graded completely. It beat Claude Opus 5.5 at `medium` by 2.8 points (95% interval 1.4 to 4.3) and Claude Sonnet 5.5 at `high` by 5.2 points (4.0 to 6.5). The lead was expensive: $6.10 per task, against $1.68 for Claude Opus 5.5 and $1.13 for Claude Sonnet 5.5. All of these ran on the Messages API with adaptive thinking. On the full 50-task subset, where stopped attempts score 0, its margin over Claude Sonnet 5.5 shrank to 0.2 points.